**Which C# SDK release introduced each mid-2026 model**

Between late June and early September 2026, three releases of the Anthropic C# SDK added support for new Claude models. The release of 2026-09-01, numbered 12.45.0, brought two at once: `claude-fable-5-1` and `claude-mythos-5-1`. The earlier release of 2026-07-24, numbered 12.39.0, added `claude-opus-5`. Before both, release 12.33.0 of 2026-06-30 added `claude-sonnet-5`.